Darnell administers Claude for an architecture studio. He wants project activity for the structural team, but all he has is the group's plain UUID, and one engineer moved out of that team at lunchtime on the day he cares about.

With `filter[]` on the Claude API's beta Get Chat Project Usage endpoint, `GET /v1/organizations/analytics/apps/chat/projects` (Claude Enterprise plan, `read:analytics` scope), his UUID is enough. The `rbac_group_id` dimension accepts a bare group UUID or the tagged id `rbac_group_...`, as emitted in responses and by the spend-limits API. The other dimensions take tagged ids: `project_id` takes `claude_proj_...` and `user_id` takes `user_...`.

The engineer still counts. The group filter uses time-of-usage attribution, matching users who held the group at any point during each covered UTC day, so she matches `filter[]=rbac_group_id:{id}` for that day.